A referee-assignment service for youth soccer leagues wants written acceptance criteria for people who join while adding its connector in Claude. So far the draft says only "try it on staging."

For connector sign-up, part of signing in with Claude (a beta service), a passing run on a test server has a definite sequence. It begins with the server added to Claude as a custom connector and `&idp_hint=claude` added to the authorization endpoint's URL. Then:

1. Signing in with the test Claude account shows Claude's approval page.
2. After approval, your sign-up steps appear, if you have any.
3. Your permission screen appears, where the person allows Claude access.
4. Allowing access returns the browser to Claude with the connector connected.

Add one check on order: your privacy policy and terms appeared before the account was created. Finish by removing the custom connector from Claude.